An editor on a research desk keeps receiving drafts whose bibliographies are one undated, unsorted list of pasted web addresses. He wants a fixed layout that readers can follow back to each filing or call.

Task 5 of the initiating-coverage skill, in Anthropic's anthropics/financial-services repository, gives Claude such a layout for the "Data Sources & References" appendix of an initiation report. Entries are grouped into five categories:

- SEC filings (10-K, 10-Q, DEF 14A, 8-K) with EDGAR links
- Earnings calls, with transcript links
- Company materials, such as investor presentations and press releases
- Industry reports (Gartner, Forrester, etc.)
- News articles

Each source carries a date. The skill marks one rule as critical: all URLs must be clickable hyperlinks, not plain text.